Your own comments and those of some reviewers get Claude's attention by default while Claude Code runs a watch on your pull request. A review bot, such as a lint bot, can join that group if you trust it. To have Claude work on what the bot posts, give its name to the `/steward` command with a `+` in front. For a bot called `my-lint-bot`, you type `/steward +my-lint-bot`.